A green "working" light on a film festival's submissions console stays lit after a programmer interrupts the Claude Managed Agents (beta) agent that tags entries. The light is wired to the latest status of a workflow run, the job with many pieces that the agent started through dynamic workflows.

That wiring is right as far as it goes. For an open run, the newest status event, `workflow_run.status_running` or `workflow_run.status_idle`, says whether it is running or idle, once the run has such an event.

The signal has two limits that the console should reflect. `workflow_run.status_running` doesn't mean that any thread, meaning one of the separate contexts the server creates for the run, is at work. And a run paused after an interrupt might still show as running. A label such as "open, last reported running" is accurate, with a third display for runs that have no status event yet.